Claude Code may have reached a macOS or Linux computer through npm in two ways, globally or as a legacy local install, and either can conflict with the native install. To see whether a global copy exists, query npm with `npm -g ls @anthropic-ai/claude-code 2>/dev/null`. To see whether the older local copy exists, list its directory with `ls -la ~/.claude/local/`. An answer of `No such file or directory` from that listing tells you the location holds no install.